An alert rule at a ferry operator emails the IT lead when a certain Claude role's permissions change. The rule finds the role by its name, copied from the claude.ai screen, and it matches nothing.

Names are the wrong key for Claude Enterprise custom roles. The Admin API gives a role's name in `display_name`, and for a role provisioned by Anthropic that value can differ from the label claude.ai shows. Anthropic might also change the name later, so even a corrected string could stop matching.

The lasting reference is the role's `id`. Put it in the rule's configuration and look up the current name when composing the email, using Python and a key with `read:members`:

```python
client = anthropic.Anthropic()

role = client.beta.organization.rbac_roles.retrieve("rbac_role_01CdEfGhIjKlMnOpQrStUv")

print(f"id: {role.id}")
print(f"display_name: {role.display_name}")
```